Migration from Claude Models on Google Cloud (Anthropic managed) to Claude Models on Google Cloud (Google managed) has five steps:

1. Set up access by checking that the project and the calling identity meet the requirements.
2. Install the SDK package that provides the Vertex client.
3. Replace the import and the client.
4. Check model IDs and confirm that no feature you use is unsupported.
5. Run a test request, then run your own code.

Read about the Google-managed rate limits before you move production traffic.